`compliance_local_session` is the `type` of each item in the `data` array that the Claude Enterprise Compliance API returns from `GET /v1/compliance/apps/sessions/local`; a `next_page` token sits beside that array. Items carry `id`, `organization_uuid`, `workspace_id`, `user`, `product_surface`, `created_at`, `updated_at`, and a `tags` object. Both `workspace_id` and `user.email_address` can be `null`.

```json
{
  "data": [
    {
      "type": "compliance_local_session",
      "id": "clls_01HyLqMnOpQrStUvWxYzAbCd",
      "organization_uuid": "9a1e0000-0000-0000-0000-000000000000",
      "workspace_id": null,
      "user": {
        "id": "user_01HqRsTuVwXyZaBcDeFgHiJk",
        "email_address": null
      },
      "product_surface": "claude_code",
      "created_at": "2026-07-08T09:15:43Z",
      "updated_at": "2026-07-08T09:52:10Z",
      "tags": {}
    }
  ],
  "next_page": "page_AAEfQx7mPdLkq9Rt2VwHbZk"
}
```